A treasury analyst whose company wallets have long descriptive names notices that one appears cut short in a transaction picture and wonders if something broke. Nothing did. The tres-tx-story skill in the TRES Finance plugin for Claude Code limits the text inside each node of its diagram so that it fits the shape.

A wallet circle (radius 46) holds three lines at most: the name, the address in a monospace font, and the role. Wallet names longer than 10 characters are truncated.

The contract rectangle (160 wide, 110 high) holds up to five lines: name, subname, function, monospace address and type. Every line is centred at x=328 and must fit within 152px, which the skill puts at about 21 characters at 9px. Anything longer is truncated.